An advisor, the second model that an executor consults, is not always reachable: it can be turned away under load, and a consult can time out. Anthropic handled the two cases differently when testing Claude Opus 5.5 with a Claude Fable 5.1 advisor on its internal agentic-coding benchmark. The 279 attempts in which the advisor was turned away were run again. Attempts with timed-out consults were kept. In total, 1,845 attempts were scored.